Matching specifications and matching prices under two names have a simple explanation: the names point to one model. One name is Claude Fable 5. The other belongs to the version Anthropic provides for defensive cybersecurity work, and only organizations that have passed through Anthropic's verification programs can obtain it. That version is Claude Mythos 5, called with the model ID `claude-mythos-5` on the Claude API.